Before an engineer on Claude Platform on AWS can list Access Transparency events, the IAM principal whose AWS credentials sign the request must hold the right permission. Those events record views of your data by Anthropic personnel, and they come from a signed `GET` to the Compliance API Activity Feed at `/v1/compliance/activities`. The action that the principal needs for this read is `aws-external-anthropic:ListComplianceActivities`.